A privacy counsel opens a drafted response package on a machine with no legal database linked. She wants to know whether the cited deadlines were looked up or recalled.

The dsar-response skill in Anthropic's privacy-legal plugin (claude-for-legal repository) covers this with a pre-flight check. Before producing either Data Subject Access Request (DSAR) letter or the internal exemption analysis, Claude checks whether a legal research connector is reachable: Westlaw, an EUR-Lex or regulator-site connector, or a firm-configured research MCP. If none is configured or none returns results, the **Sources:** line of the internal reviewer note records it, for example:

`not connected — cites from training knowledge; claimed exemptions, response deadlines, and extension mechanisms are especially fabrication-prone, verify before asserting any exemption to a data subject or regulator`

That note stays off the outward-facing letters, no standalone banner appears, and `[model knowledge — verify]` tags remain inline.